A Compliance API request sent without a version header can fail with HTTP 400 on certain endpoints, such as the Security posture endpoint. The error type is `invalid_request_error`, and the message reads `anthropic-version: header is required`. Because this response comes from only some of the endpoints on Claude Platform's Compliance API, a client may meet it on one call and not on another. The header that was missing is `anthropic-version`, and it belongs on each request, carrying an available API version as its value.